**Q: I want code running in Claude's sandbox to call my tools. I'm on `code_execution_20250825`. Is that version enough?**

It isn't. The feature you're describing is programmatic tool calling from within the sandbox, and `code_execution_20260120` is the code execution version that adds it. Here is how the versions of this Claude API server tool line up:

- `code_execution_20250522` is legacy and supports only Python.
- `code_execution_20250825` adds Bash and file operations.
- `code_execution_20260120` adds programmatic tool calling.
- `code_execution_20260521` discloses the per-cell time limit in the tool description.

The two 2026 versions are capability-keyed, so they and the versions they build on are both current. Projects that don't need the new capability can remain on `code_execution_20250825`. Model support varies by version.